**How a Zeeg voice agent call begins**

*Question: If one of Zeeg's AI phone agents rings a customer, the customer finds out it's an AI right away, correct?*

That matches what the Zeeg plugin listing in the Claude marketplace says. According to the listing, every Zeeg voice agent call opens by telling the person that an AI is calling, and that the call is recorded and transcribed. So the person on the line hears about the AI caller, the recording and the transcription at the start of the call. The listing describes this as applying to every voice agent call. These are the same AI phone agents that the Zeeg plugin lets you review and tune from Claude.